A startup founder runs a demo research chat, sees each reply land in one piece with no error anywhere, and starts hunting for a bug in her code. The `skill.md` of Anthropic's Chat SDK × Claude Managed Agents quickstart (`anthropics/claude-quickstarts`, `managed-agents/chat-sdk`) lists this among its gotchas: token previews, the text fragments streamed while a message is written, are gated per organization. It says the streaming feature is still enabled per organization while the 2026-07-01 update rolls out.

Without the gate, everything works and nothing streams. The `event_deltas` query param, which requests previews, is silently ignored. No `event_start` event, the one that announces an upcoming message, ever arrives. Every reply posts whole. In the words of `skill.md`: "That is the org, not your code."